Collaborate, build and delegate are the three verbs Anthropic uses to chart the evolution of AI at work. "Collaborate with Claude" belongs to 2023, when Claude enabled asking questions and getting answers. "Build with Claude" marks 2025, when Claude Code enabled accelerating development cycles and shipping faster. "Delegate to Claude" marks 2026 and refers to Claude Cowork. The timeline appears in Anthropic's guide "Deploying Claude across your organization."